# How strict tool input arrives in a stream

With strict tool use on the Claude API, a tool marked `strict: true` receives inputs that conform to its JSON Schema. Streaming such a call has two delivery patterns. The input may come one parameter at a time, or it may come all at once at the moment the call ends. In both patterns, the `tool_use` block starts when its first input is ready.

Client code needs to plan for both patterns. Two kinds of request show the all-at-once behavior: those that use a JSON output format, and those that Inference hooks govern. In these requests the whole call is delivered at the end, so an interface that displays arguments as they appear will have nothing partial to show.

Receiving part of a call does not mean that the rest will follow. A call can end unfinished, and the block is then left open. An open block has three marks:

- No `content_block_stop` event is ever sent for it.
- Its input is cut short.
- It is the last block, with nothing after it.

A stream in this state finishes in one of three ways. It may report `stop_reason: "schema_enforcement_failed"`, it may stop early for a reason such as `max_tokens`, or it may deliver an `error` event. Whichever ending occurs, leave the open block out of the conversation that you send in your next request.

Take a `search_flights` call whose `destination` parameter has streamed in before the response hits `max_tokens`. The client holds a truncated input and never sees `content_block_stop` for that block. It should neither run the search nor send that block back to the API.